**Apify plugin for Claude**

The Apify plugin is listed in the Claude marketplace, and it supports two kinds of work. Users can run ready-made Actors from Apify, or they can build and publish Actors of their own. An Actor is a serverless cloud program for web scraping, automation and data processing. In the wording of the plugin's listing, Apify is "the largest marketplace of tools for AI."